Amazon Bedrock, Microsoft Foundry, and Google Cloud each have their own step in a migration to Claude Opus 5.6. On Amazon Bedrock, check your endpoint and regional prefix. On Microsoft Foundry, create a deployment hosted on Anthropic. Both steps hold for any starting model. With Claude Models on Google Cloud (Google managed), use a global or multi-region endpoint if you are coming from Claude Opus 4.6, 4.5, or 4.1.